An organization that uses both Claude Enterprise and Claude Platform can send the activity logs of each to one destination for real-time monitoring. Automated detection, investigation, and response then run on those logs inside the same tool. That destination is the Sumo Logic Intelligence Operations Platform, fed by Sumo Logic's integration with the Claude Compliance API. On the Claude Enterprise side, the activity feed covers user logins, admin actions, and configuration changes, and the Primary Owner has to enable the API first.